**`action: "accept"` in MCP elicitation**

`action: "accept"` is the elicitation response a Model Context Protocol (MCP) client sends, under specification version 2026-07-28, when the user explicitly approved a server's request for information and submitted it, for example by clicking "Submit", "OK" or "Confirm". What accompanies it depends on the mode. In form mode, where the server requests structured data with a JSON schema, `content` holds the submitted data matching that schema:

```json
{
  "action": "accept",
  "content": {
    "propertyName": "value",
    "anotherProperty": 42
  }
}
```

In URL mode, where the user is directed to an external URL, the `content` field is omitted.